**We re-run our policy helper on an interval. Will one bad refresh kick developers out of their sessions?**

It won't. When a background refresh of a Claude Code `policyHelper` fails, the last successful policy stays in effect. That differs from a failed startup run, where Claude Code refuses to start.

The problem remains visible: `/status` shows the failing refresh and its reason until a refresh succeeds. Each refresh, scheduled by `refreshIntervalMs`, is held to the same `timeoutMs` and the same failure rules as the startup run, so a non-zero exit, a timeout, or malformed stdout all count as failures. While refreshes keep failing, policy changes don't reach the running session.